The Claude Approvals check, part of Claude Ship on Team and Enterprise plans and in public beta, blocks a merge only where you make it a required check in GitHub. It also normally doesn't block in observe mode, the mode in which the check reports what your approval policy would decide. Where it isn't required, the check still reports who has to approve a pull request, but it doesn't stop the merge.